Knowing a file's path is enough to add it to a Claude Managed Agents memory store (public beta, persistent text files for agents), but changing it afterwards requires its `mem_...` ID. The two write operations on `client.beta.memory_stores` in the Python SDK address their targets differently. A new memory is placed by path with `memories.create(store_id, path=..., content=...)`, which returns `409` if that path is taken. An existing one is located by ID with `memories.update(mem_id, memory_store_id=..., path=..., content=...)`. In the update call, `path` supplies a new name for the memory, and the ID decides which memory is changed.